**Where does the Claude Approvals policy go, and is `.yaml` OK as the extension?**

Put it in your repository's root as `.claude/approvals.yml`, then merge it into the default branch. The merge matters: Claude Approvals reads policy files from the default branch, so a file that only exists on a feature branch isn't in effect yet. Its rules apply after it lands.

The longer extension works too. Approvals reads `.claude/approvals.yaml` wherever the `.yml` file is absent. That makes `.yaml` the fallback name, so if you pick it, make sure there's no `.claude/approvals.yml` sitting in the same place.